**Q: Our Claude Desktop EDR install event says `refused_guest` with `signature_expired`. I figured the install script ran and hit an error. Should I debug the script?**

The script didn't run, so debugging its behavior won't help. On the `lam_vm_edr_extension_install_failed` event, an `edr_outcome_kind` of `refused_guest` means Claude's virtual machine itself declined to install the EDR (endpoint detection and response) package. The step to take is to check the package and its signature with your vendor. Besides `signature_expired`, common reasons under this kind are `signature_file_missing`, `signature_invalid`, `vendor_unknown` and `script_missing`. A script that ran and failed is reported under a different kind, `script_failed`.